A birdwatching app's agent identifies species from descriptions, and the developer wants answers drawn from a few ornithology sites. She also wonders whether narrowing the sites keeps users' questions from leaving for an outside service.

On Claude Managed Agents (beta), setting `allowed_domains` on the `web_search` tool meets the first goal. The list names the sites that results may come from, so she includes only those she trusts to be accurate. Because search results include text from pages, the list also limits which sites' text reaches the agent.

It does not meet the second goal. The search query still reaches the search provider, whatever the list contains. The field is spelled `allowedDomains` in Java and PHP and `AllowedDomains` in C# and Go, and it should be set on `web_fetch` as well.